`storage_bucket_required` calls for two checks when it appears on an Enterprise Frontier Safeguards (EFS, beta) request to Claude Models on Google Cloud (Google managed). The first concerns storage: the Cloud Storage bucket that the platform saved for the request's region must have the status `active`. The second concerns enrollment: EFS must have been turned on for the Google Cloud project that calls Claude.